**How workflow run failures show up in Managed Agents**

If a workflow run (background work started by the agent of a Managed Agents session, Claude API beta) finishes with `result.type` set to `error`, the client sees the same `error` twice: first in a dedicated event, then in `workflow_run.status_ended`. The dedicated event is emitted when a run meets an error, and also when an error prevented the run from being created at all. It is the workflow run error event, `BetaManagedAgentsWorkflowRunErrorEvent`.